**Q: I'm new to the Anthropic Python SDK. Could someone show a full call where Claude Opus 5.6 runs at high effort but drops to low for a simple follow-up?**

This uses per-message effort, a beta feature in which an empty system message sets a new effort level for later turns. Call `client.beta.messages.create` and pass the beta name in `betas`:

```python
client = anthropic.Anthropic()

response = client.beta.messages.create(
    model="claude-opus-5-6",
    max_tokens=4096,
    output_config={"effort": "high"},
    messages=[
        {
            "role": "user",
            "content": "Plan a migration from SQLite to PostgreSQL in three short steps.",
        },
        {
            "role": "assistant",
            "content": "1. Export the SQLite data. 2. Create the PostgreSQL schema. 3. Import the data and verify row counts.",
        },
        {"role": "system", "content": [], "output_config": {"effort": "low"}},
        {"role": "user", "content": "Summarize the plan in one sentence."},
    ],
    betas=["mid-conversation-output-config-2026-07-01"],
)
```

The top-level `output_config` remains `high`. The system message sets `low`, which begins with the summary request that follows it.